**Model failures at Emergent compared with Claude's reported results**

Emergent is an AI platform whose autonomous coding agents run in cloud-based development environments. There they write code, manage databases, handle deployment and debug issues without human intervention. Anthropic's customer case study describes three critical technical challenges that Emergent faced with language models. Emergent tested leading proprietary models and open source options, and the case study reports that Claude proved substantially better on the dimensions that mattered most. It does not name the Claude version or the other models tested.

| Area | Challenge Emergent faced | Result reported for Claude |
|---|---|---|
| Instructions | Models forgot instructions within the same session. | Instructions given once stayed consistent throughout entire projects. |
| Completeness | Models wrote partial code with comments like "rest remains the same," which made the output unusable for actual development. | Claude consistently generated full code files of 500+ lines without truncation. |
| Commands | Models consistently failed to maintain correct syntax and parameter ordering. | Command execution showed high accuracy in tool-calling syntax and multi-step workflows. |

The case study ranks the command problem as the most serious of the three. Emergent's agents needed to execute hundreds of terminal commands.

A second comparison concerns workflow length. After Emergent gave Claude full access to virtual machines, projects could complete workflows of 100+ steps, against 10-15 steps previously. According to the case study, the agents built full-stack applications with separate frontend and backend architectures and handled complex features like WebSockets, real-time updates and payment processing. They also recovered from errors automatically by fixing their own mistakes.